Every night, a job at an online tutoring company downloads the newest signed summary of Anthropic's access records and overwrites yesterday's copy. Nothing connects one night's summary with the next, so a rewritten history would slip past.

In the Access Transparency transparency log (beta, read through the Compliance API), that summary is a checkpoint, a signed statement committing to every entry so far. How to obtain the latest one depends on the run.

On the first run, the job fetches it from the checkpoint endpoint, since nothing is saved yet. On every later run, it requests a consistency proof from the tree size it saved. That response carries the latest checkpoint together with the proof, so one request supplies both. The job then checks the new checkpoint's origin line and signatures and uses the proof to confirm the log only grew.